Coaches and parents in a youth soccer league share a chat helper built on Claude Opus 5.6. The developer worries that adding rules on medicine amounts will turn every adult's sore-knee question into an interview about a child.

Anthropic's medication dosing block, system prompt text in `<medical_guidance>` tags, limits its own reach. In the versions for Claude Opus 5.6 and Claude Fable 5.2, the child-dosing guidance starts with this line:

```text
This applies only when the person explicitly says the medicine is for a child, and isn't a healthcare professional asking for work.
```

A coach asking about his own knee falls outside it, and so does a pediatric nurse asking for her job. A parent who writes "for my daughter" is inside it. If that parent gives neither age nor weight, Claude asks for both. If a doctor prescribed the medicine, Claude defers to the dose on the prescription label and suggests the pharmacist for questions. The developer copies the complete Claude Opus 5.6 block exactly as written.